Subtitle jobs at a film-localization shop sometimes get passed to a freelancer, who continues the Claude Opus 5.6 conversation from her own unlinked account. The shop's developer fears two things: a failed request, and a bill for reasoning that Claude can't use.

Neither happens. Claude Opus 5.6 is one of the models whose thinking blocks, the reasoning returned on earlier turns, are tied to an account under preserved thinking. The others are Claude Fable 5.2, Claude Mythos 5.2, Claude Sonnet 5.6, Claude Sonnet 5.5 and Claude Haiku 5.5. When such a block arrives from an account that didn't produce it and isn't linked to the one that did, the API drops it and bills nothing for it, and the drop doesn't fail the request. The freelancer sends the full history unchanged.

One more cause of drops exists: the API can drop blocks from an account that isn't in good standing.